**Getting a pairing code after an outdated install blocks it**

To get `@Claude connect` to return a Claude Tag pairing code again, the Claude Slack app has to be installed over the existing copy by a Slack workspace admin. The admin starts from **Add to Slack** on Claude for Slack or from the **reinstalls the Claude app** link in Claude's reply, reviews the added permissions on Slack's consent screen and approves them, then sends `@Claude connect` once more. Success shows up as a code in place of the error "This workspace's Claude app installation is out of date".